Geology field reports use terms that seldom appear in everyday writing. To embed such text well for a retrieval system alongside Claude, look for a third-party model trained on more data or on data closer to the field, since that generally improves in-domain embeddings. When the vocabulary is unique, performance can also improve if the vendor continues training on your private data or specializes a model for that narrow domain. These checks correspond to the selection factors called dataset size and domain specificity, and customization.